Priya leads a small mobile team that tracks bugs in Linear. She wants teammates to mention an AI agent on an issue and get its answer back as a comment, and she does not want to run a database to remember which conversation belongs to which issue.

The Linear × Claude Managed Agents bridge, in `managed-agents/linear` of the anthropics/claude-quickstarts GitHub repository, is a stateless webhook bridge built this way. Linear sends an `AgentSessionEvent`. The bridge creates a Managed Agents session and attaches routing metadata to it (`linear_session_id` and `linear_org_id`). When the run is done, a `session.status_idled` webhook arrives. The bridge retrieves the session, reads the metadata, and posts the reply to Linear with `createAgentActivity`. Because that metadata is the only routing state, Priya needs no database and no mapping table.